**Q: My domain now has two MCPv1 TXT records with different keys, plus TXT records for other services. Won't the older key win and break my MCP Registry login? Should I wipe them all?**

No on both counts. During DNS authentication, the official MCP Registry (in preview) tries all valid published MCP keys, so a different key in another TXT record does not take precedence over the correct one. What login needs is at least one record holding the public key for the private key that `mcp-publisher login dns` uses. For cleanup, remove retired MCP authentication records once they are no longer needed. Keep the keys that are still in use, and leave the TXT records for other services in place.